# Self-test: webhooks for scheduled deployments

These exercises concern Claude Managed Agents webhooks (beta). A scheduled deployment starts runs on a schedule, and each successful run creates a session.

**1. A scheduled run is rate limited. Does `deployment.paused` fire?**
No. Rate limits are recoverable failures, and those don't pause a deployment. The event fires on a requested pause, or automatically after an unrecoverable error such as an archived subagent or an archived environment.

**2. Does `deployment_run.succeeded` mean that the agent finished its task?**
It means only that the scheduled run created its session. To follow the work, subscribe to session events or fetch the deployment run for its `session_id`.

**3. How is a `deployment_run.failed` event matched to its start?**
Compare `data.id`. It is the run ID, shared with the run's `deployment_run.started` event. The error details come from fetching the deployment run.

**4. Which `deployment_run` events does a manual run send?**
None, because these events are limited to scheduled runs.

**5. An agent is deleted. It had one scheduled deployment and one without a schedule. What happens to each?**
The scheduled one is archived when its next run comes due. The other is not archived automatically. Had the agent been archived, `deployment.archived` would have followed from that, as it does from archiving a deployment directly.

**6. Which events announce a new deployment, a changed schedule and a resumed one?**
They are `deployment.created`, `deployment.updated` and `deployment.unpaused`.

**7. Which event warns that an `mcp_oauth` credential in a vault can't be refreshed?**
That is `vault_credential.refresh_failed`, caused by an invalid refresh token or an irrecoverable OAuth server error.